Archive distribution, a feature dropped from SEP-2640 (the Model Context Protocol Skills Extension, created 2026-04-23), offered two benefits. A host could have fetched a multi-file Agent Skill with a single `resources/read` request, where the final design needs one per file. An archive could also have carried UNIX file metadata, namely executable bits and symlinks, which individually served MCP resources cannot represent. The Core Maintainers removed the feature during review, so neither benefit is available in the extension as accepted.